**Q: I've read that HTTP is the only stateless MCP server type a Claude Code plugin can use. True?**

That is correct. In the plugin-dev toolkit's comparison of MCP (Model Context Protocol) server types, HTTP is marked stateless, while stdio (standard input/output), SSE (server-sent events) and WebSocket are all stateful.

The comparison also gives each type a transport and a direction. For stdio, the transport is a process and communication is bidirectional. SSE uses HTTP/SSE and runs server→client. HTTP uses the HTTP transport in a request/response pattern. WebSocket uses the WebSocket transport and, like stdio, is bidirectional.